Why can a control such as single sign-on still report its old value right after someone has switched it? A change made within the last few minutes is not guaranteed to appear in an organization's Security posture results, even though each request evaluates the controls anew. A check that confirms a new setting should allow for that delay and read the results again later. This caveat applies to the Compliance API's Security posture endpoint, `GET /v1/compliance/organizations/{organization_id}/security_posture`, whose `evaluated_at` field gives the time of the evaluation.